**My plugin archive looks fine, but uploading it into our Git-backed marketplace gives a 400. Isn't any marketplace we own a valid target?**

No, ownership alone isn't enough. `POST /v1/organizations/plugins` in the Plugins API (Claude Enterprise organizations only) uploads into organization-owned `manual` marketplaces. It answers `400` when the target marketplace is synchronized from Git. It gives the same status when the marketplace is full, meaning it already contains 1,000 plugins.

You have two ways forward. You can set `marketplace_id` to another `manual` marketplace and upload there. For the Git-synchronized marketplace, you can make the change in its repository instead of uploading through the API.